**One message covers all later transcripts**

Nobody has to repeat the note-taking request after each call. A single message in the project channel is enough: every later transcript from the call recorder gets read by Claude, and the reply lands in that transcript post's own thread. This holds while Respond automatically is on for the channel and the recorder's posts tag @Claude. Claude Tag calls a send-once instruction of this kind a standing responsibility.